**"Compose only reads `.env`, so my shell doesn't matter"**

*Question:* As far as I know, my self-hosted Claude Managed Agents server takes its config from files. I've got `ANTHROPIC_BASE_URL` set in my profile for other work. Harmless during a Docker Compose upgrade, yes?

*Answer:* No. Compose passes that value to your server, which then uses it for model calls. The same goes for `ANTHROPIC_API_KEY` and `ANTHROPIC_AUTH_TOKEN`. Clear all three in the terminal where you run the upgrade's Compose commands:

```bash
unset ANTHROPIC_BASE_URL ANTHROPIC_API_KEY ANTHROPIC_AUTH_TOKEN
```

One variable goes the other way. If your stack has a custom project name, export that name as `COMPOSE_PROJECT_NAME` in the same terminal.